**How do I see which memories are saved in one of my memory stores through the Claude API?**

Call List Memories, a beta endpoint of the Claude API: `GET /v1/memory_stores/{memory_store_id}/memories`. A memory is a text document stored at a path inside a memory store, and this endpoint lists the memories of one store per request. You choose the store by putting its ID, which has the form `memstore_...`, into the URL as the `memory_store_id` path parameter. For the store `memstore_01Wf3kQ8tZxB2mVr7HcJ4aNd`, the request looks like this:

```bash
curl https://api.anthropic.com/v1/memory_stores/memstore_01Wf3kQ8tZxB2mVr7HcJ4aNd/memories \
    -H 'anthropic-version: 2026-10-21' \
    -H 'anthropic-beta: agent-memory-2026-07-22' \
    -H "Authorization: Bearer $ANTHROPIC_API_KEY"
```

The response holds one page of results in its `data` array.